Bus-driver rosters for a mid-sized city take an agent hours of juggling shift rules, depot limits and swap requests. The developer's first test run leaves conflicts in several rosters, and he assumes he needs the most powerful model available to him.

That model is Claude Fable 5.2 (`claude-fable-5-2`), the current Fable and Anthropic's most capable model open to all customers, meant for demanding reasoning and long-horizon agentic work. It is still not the starting point for most workloads.

The recommended order begins with Claude Opus 5.6 (`claude-opus-5-6`), which costs $4 input and $20 output per million tokens against $8 and $40 for Claude Fable 5.2. Its default effort is `medium`, so he should raise the effort and rerun his roster evals. If conflicts remain at higher effort, he moves the agent to Claude Fable 5.2.